The `amount` under `max_list_cost` is the number in a Claude Managed Agents session budget, the hard USD spend cap available in the `managed-agents-2026-04-01` beta. It counts minor currency units, meaning cents, and it travels in the JSON body as an integer wrapped in quotes. A cap of $40.00 is therefore `"4000"`, and a cap of $25.00 is `"2500"`.

```json
"max_list_cost": { "amount": "4000", "currency": "USD" }
```